No connector gets added to Claude when someone authenticates on your own website, and using their Claude account to do it changes nothing about that. If you offer signing in with Claude, which is in beta, and people often begin at your product, give them a direct route to the connector. On the screen they reach right after logging in, place a link to your directory listing, whose address is `https://claude.ai/directory/connectors/` followed by the listing's slug. Present that link as a **Connect to Claude** button.